**Confirming that a follow-up reached a Claude Code cloud session**

After posting a message to a Claude Code cloud session from the terminal, three lines tell you the send worked: a confirmation, the ID of the session, and a link that opens the session on claude.ai/code.

```
Sent to cloud session.
Session ID: session_01HJKLMNOPQRSTUVWXYZ
View: https://claude.ai/code/session_01HJKLMNOPQRSTUVWXYZ?from=cli&m=0
```

Follow the `View:` link to see the session itself. These lines come from a successful run of `claude -p "your message" --cloud <session-id>`.